**One request, read line by line: the Claude Code Analytics API**

Consider this cURL command, which asks Anthropic for Claude Code productivity data:

```bash
curl "https://api.anthropic.com/v1/organizations/usage_report/claude_code?starting_at=2025-09-08" \
  -H "anthropic-version: 2026-10-21" \
  -H "x-api-key: $ANTHROPIC_ADMIN_KEY"
```

The first line holds the path `/v1/organizations/usage_report/claude_code`, followed by the query parameter `starting_at` with the date `2025-09-08`. This endpoint belongs to the Claude Code Analytics API, a part of the Admin API meant for organizations that use the Claude Platform. Its metrics are daily and broken out by user. They cover sessions, lines of code, commits, pull requests, tool acceptance, and estimated cost by model.

The second line sends the `anthropic-version` header with the value `2026-10-21`.

The third line authenticates the call. The `x-api-key` header carries a Console Admin API key, read here from the environment variable `ANTHROPIC_ADMIN_KEY`. Obtaining that key has two preconditions: the organization needs access to the Admin API, and an organization admin has to create the key on the Admin keys page in the Claude Console, at https://platform.claude.com/keys/admin-keys. Using the Claude Code Analytics API is free for Claude Console organizations on the Claude API.

The words `usage_report` in the path can mislead. The endpoint delivers product analytics about Claude Code, and the cost figure among its metrics is an estimate by model. A developer who wants token usage and cost data should turn to the Usage and Cost Analytics API, which serves Claude Console organizations and Claude Enterprise organizations alike.